`uv run client.py <server_command> [args...]` is the command line for the Python client in the 2026-07-28 Model Context Protocol (MCP) client tutorial. Everything after `client.py` is the command that starts the MCP server, along with its arguments. `main()` forwards those words as `sys.argv[1:]` to `connect_to_server`. With no server command, it prints the usage message to standard error and exits with status 1.

```python
if len(sys.argv) < 2:
    print("Usage: uv run client.py <server_command> [args...]", file=sys.stderr)
    sys.exit(1)

client = MCPClient()
try:
    await client.connect_to_server(sys.argv[1:])
    ...
finally:
    await client.cleanup()
```